Priya runs learning and development at a logistics company. Each quarter she messages team leads to ask who in the organization has signed up for Academy, then pastes the replies into a spreadsheet. A developer on her team offers to fetch the list with a script instead.

The Anthropic TypeScript SDK has a method for this among its organization methods, under `client.organization.academy.enrollments`, where `client` is the SDK client:

```ts
client.organization.academy.enrollments.list({ ...params });
// GET /v1/organizations/academy/enrollments
// returns AcademyEnrollmentsPageCursor
```

The call lists the organization's Academy enrollments and takes only the request parameters, with no ID in front of them. Its return type is `AcademyEnrollmentsPageCursor`. It sits under `client.organization`, not under `client.beta`, and `list` is the one method offered for enrollments.